**Recommendations without file changes**

Asking for advice on Claude Code automations does not have to alter a project. With the claude-code-setup plugin from anthropics/claude-plugins-official, the result is a set of recommendations, and no files are created or edited along the way. A user who likes a suggestion has two routes: build it personally, or make a separate request for Claude's help in building it. This read-only design belongs to the plugin's skill, `claude-automation-recommender`.